`content_too_large` and `url_sources` are two additions to the web fetch tool that reached the Anthropic CLI (`ant`) in consecutive releases. `content_too_large` is an error code of the `web_fetch` tool, added in version 1.32.0 on 2026-09-10. `url_sources` was added to the tool in version 1.33.0 on 2026-09-15.